**Q: My Claude Code cloud session sat idle and just woke up. If Claude calls a plugin's MCP tool right away, do I need to reconnect the server first?**

No manual step is needed for that call. In Claude Code cloud sessions, an MCP (Model Context Protocol) call to a plugin server that isn't connected yet starts the server on demand and waits for it to connect. A plugin server is an MCP server bundled with a plugin, and the moment right after an idle session wakes is one example of when it may not be connected. The call itself triggers the startup, so that first call includes the wait for the connection.